The beta tool versions `computer_20251124` and `computer_20250124`, which predate Claude's computer use toolset, have token overhead figures of their own. They add 466–499 tokens to the system prompt, and each tool definition costs about 735 input tokens, a number that was measured with `computer_20250124`. Neither figure describes `computer_toolset_20260801`, whose default declaration adds about 4,500 input tokens instead.